# Welcome memo for a new operator of self-hosted Claude Managed Agents

You are taking over our self-hosted Claude Managed Agents server, so here is how it reaches Claude and what you can change.

**Getting in.** Self-hosting is offered on request, and the request goes through the Anthropic account team. If a Claude Console organization you belong to already has access, sign in to the Claude Console and switch to that organization.

**Where model calls go.** One setting, `inference.provider`, chooses the destination. Leave it alone and you get `anthropic`: calls go to the Claude API, authenticated with `ANTHROPIC_API_KEY`. The four alternatives are `bedrock` for Amazon Bedrock, `vertex` for Claude Models on Google Cloud (Google managed), `foundry` for Microsoft Foundry, and `gateway` for a model gateway that we run ourselves.

**What happens to the Claude API key.** Any of those four alternatives makes it unnecessary. The server then pays no attention to `ANTHROPIC_API_KEY`, `ANTHROPIC_AUTH_TOKEN`, or `ANTHROPIC_BASE_URL`. A single exception exists: you can tell the server to read a model gateway's key from one of those variables. Under `gateway`, the credential is whatever key or token the gateway accepts.

**What happens to the agents.** Usually nothing. Agent definitions name models by Claude API ID, for example `claude-opus-5-6`, and the server translates that ID for the provider. A definition keeps working as written, provided the new provider serves its model.

Two cautions apply before you propose a change. Support for some tools and agent settings differs from one provider to the next, so look up feature support first. And when a model is newer than our server's release, it might have to be added to the server's settings.